**IDs, prefixes and limits for the Claude Mythos models**

Claude Mythos appears in two versions on Amazon Bedrock's `bedrock-runtime` endpoint, both with limited availability:

| Model | Base model ID | Prefixes |
| :-- | :-- | :-- |
| Claude Mythos 5.2 | `anthropic.claude-mythos-5-2` | `global`, `us`, `eu` |
| Claude Mythos 5.1 | `anthropic.claude-mythos-5-1` | `global`, `us` |

Use of either one is restricted to organizations that have been verified through Anthropic's verification programs. The Cyber Verification Program is an example of such a program.